**I maintain Claude Managed Agents clients in TypeScript and C#. As I remember it, every built-in tool uses the same config type. Still true?**

That's outdated. Anthropic's typed SDKs now model each entry in the agent toolset's `configs` array as a member of a union with eight members, one per built-in tool, discriminated by `type`. `BetaManagedAgentsWebFetchToolConfigParams` is the member for `web_fetch`, for example.

Your two clients are affected differently. In Python, TypeScript and Ruby, dicts and hashes holding just `name`, `enabled` and `permission_policy` are unchanged, so TypeScript entries of that shape can stay. In Go, Java, C# and PHP, `configs` is the union itself. C# code written when all tools shared one config type must be updated to build each entry from its per-tool type.